Sofia's runbook for her university lab's proxy VM begins with a command that creates a locked-down empty file for a secret. The secret is nearing its expiry, and she is about to rerun the runbook from the top.

For Claude Code's self-hosted Agent Proxy (public beta), that command belongs to first-time setup. Before the Agent Proxy key is issued on claude.ai, an empty key file is created on the VM at the path that the proxy's systemd unit names:

```bash
sudo install -m 600 -o agent-proxy -g agent-proxy /dev/null /etc/agent-proxy/agent-proxy-key
```

The file gets mode 600, with `agent-proxy` as owner and group. The same command empties a file that already exists, so anyone replacing a key skips this step. Sofia's file is already there with the current key in it, so she leaves the command out and marks it in the runbook as first setup only.